**Q: I have an ask rule covering recursive deletes, so I expected Claude Code to prompt me. In auto mode the command was blocked instead. Shouldn't my rule have taken over?**

Not since Claude Code 2.1.352 (December 17, 2026). That release changed auto mode to block a recursive delete that its safety check flags, even if an ask rule (a permission rule that prompts you) covers the command. The change applies where you can allow a blocked command.

Your rule still has a role, but it comes second. Auto mode blocks the flagged delete first. Once you allow a retry, the ask rule's prompt opens. Note the scope: this concerns recursive deletes that auto mode's safety check flags.